Pinpointing the step at which prospects drop out of a campaign means comparing engagement and replies from one step to the next, spotting the weakest point, and picking the next thing to test. The Enginy plugin's Claude marketplace listing says this analysis runs on Enginy campaign data and is carried out by the campaign-performance-analyzer skill.